A hobbyist who moderates a forum for crypto beginners keeps seeing members ask about networks and the assets that go with them. He wonders whether the exchange plugin he is considering for Claude has any tools on that subject, or only prices and account data.

The Gemini MCP plugin, which brings the Gemini digital-asset exchange into Claude, includes two network-related tools among the 19 in its listing in the Claude plugin marketplace on claude.com:

```
gemini_get_network
gemini_get_assets_for_network
```

The first is named for getting a network, and the second for getting the assets for a network. Both carry the `gemini_` prefix shared by all of the plugin's tools. The moderator would add the plugin to Claude and put his question in natural language, since the listing says such questions get answers drawn straight from Gemini's APIs. The listing describes the plugin as read-only.